Analyzing range distribution, profiling statement and transaction fingerprints, and triaging live SQL activity on a CockroachDB cluster are tasks that have structured skills in Claude Code. All three fall under the domain named observability and diagnostics. The package that supplies them is the CockroachDB plugin for Claude Code, which appears in the Claude plugin marketplace and connects Claude Code directly to CockroachDB clusters.